To control which files a process may read or write, a sandbox needs an enforcement mechanism, and the operating system can supply one. Linux has `bubblewrap`, whose bind mounts can present directories as read-only or read-write based on configuration. For macOS there is `sandbox-exec`, driven by dynamically generated Seatbelt profiles listing the permitted read/write paths. These two native primitives are what Anthropic Sandbox Runtime (srt) uses for filesystem isolation on those platforms.